The beta cost endpoint of the Usage and Cost Analytics API, `/v1/organizations/analytics/cost`, can be called with curl by a Claude Enterprise organization. This request returns one week of Claude Tag spend, with one row per Slack user per day. `starting_at` and `ending_at` set the week, `time_bucket_width=1d` makes the rows daily, and `$ANALYTICS_API_KEY` holds a key with the `read:analytics` scope.

```bash
curl --globoff "https://api.anthropic.com/v1/organizations/analytics/cost?\
starting_at=2026-09-01T00:00:00Z&\
ending_at=2026-09-08T00:00:00Z&\
group_by[]=claude_tag_user_id&\
time_bucket_width=1d&\
products[]=claude-tag&\
limit=1000" \
  --header "anthropic-version: 2023-06-01" \
  --header "anthropic-beta: analytics-usage-cost-2026-08-24" \
  --header "x-api-key: $ANALYTICS_API_KEY"
```